**Q: I saw something called Pigment in the Claude marketplace. What does it do?**

Pigment is a plugin listed in the Claude marketplace that lets you analyze business data and build planning models in your Pigment workspace. You work through natural language, so you describe what you want in ordinary words. The listing names two kinds of work. One is analyzing business data. The other is building custom Pigment models, metrics and boards. Its one-line summary reads "Analyze business data and build planning models in your Pigment workspace." The plugin includes a set of skills, such as analyzing-pigment-data for exploring existing data and building-a-full-application for creating a complete Pigment application from scratch.